# Where Personal Finance works in Claude, and where it doesn't

Personal Finance lets Claude read bank accounts linked through Plaid and answer questions about them. It is a beta for Pro, Max, and Ultra plans in the US, and its limits fall into three groups.

**Location and account.** Only US banks can be linked. The feature itself disappears from the sidebar or side menu while you are outside the US or on a VPN that connects from another country. It returns when you do, and your banks remain linked in the meantime. A missing menu entry can also mean an ineligible plan, a Team or Enterprise account instead of a personal one, or an outdated app. It may simply not be on for your account yet.

**Product.** Personal Finance isn't offered in Claude Duet. Linked accounts are out of Claude's reach in scheduled tasks, Cowork tasks, and Claude Code, and Claude may be unable to use them in a project. Data exports don't yet contain your saved Personal Finance dashboard.

**Chat history.** A regular chat can normally draw on linked accounts, but not one that has already run code, made files, or started from an artifact. When Claude ignores your accounts, update the app on iOS or Android, ask Claude to use your linked accounts, and check that Plaid is on. A new chat outside any project is another option. If the app still fails, open claude.ai in a browser and start a new chat with the same account.